Engineers on Rafael's team drop short idea notes into a shared folder, and he turns them into proper proposals by hand whenever he remembers. Some sit for weeks.

A scheduled task in Claude Cowork automates the first draft. Rafael can ask Claude to set one up or open Scheduled in the sidebar. His request might read:

```
Set up a scheduled task for weekdays at 9am: check RFCs/inbox for new one-pagers, run /system-design on each one, and write the structured draft to a numbered folder under RFCs/.
```

Every weekday at 9:00am, the task picks up new one-pagers from `RFCs/inbox` and runs `/system-design`, the Engineering plugin's design skill, with prior-art lookup. It writes each structured first draft to a numbered folder for that RFC (request for comments).